Visibility into what employees build with AI comes, at Cox Communications, from proxying every call through the company's gateway, according to Head of AI Eric Pace. Employees receive guardrails and are told that "so long as you stay in this frame, happy hunting." Which tool they pick depends on comfort with an integrated development environment (IDE): Pace points those who lack it to Cowork and those who have it to Claude Code.